Published savings for the Claude Platform will not stay fixed. Anthropic measured them at the list prices of the time, so new models and new prices shift them, and so do traits of a given workload: transcript length, escalation rate, and how cleanly tasks divide. A team therefore tests on its own tasks, keeps that suite running once it has switched, and, before the switch, tries the best configuration in shadow on a slice of its traffic.